`org:billing_attribution` is a deprecated OAuth scope in Linked billing, the beta Claude Platform feature through which a product's customers pay for their Claude usage in that product from their own Claude organization. The product is registered in the Claude Console as an OAuth app. The newer scope for this purpose is `billing:attribution`. An app that was created before `billing:attribution` existed can still carry `org:billing_attribution` among its scopes.